**Q: Is it fine to leave the Claude Code Agent Proxy open to our whole internal network? Our firewall rules only cover IPv4 so far.**

Both need fixing. The self-hosted Agent Proxy (public beta) should accept connections on its listener, the port runners connect to, only from your runners' network or from a TLS terminator placed in front of it. You set the port; the examples use 8443. Check that no broad internal rule opens the listener more widely.

On a VM, allow SSH only from the network you connect from. The optional health listener on port 8081 may be opened to your monitoring, probes, and load balancer health checks only. Block all other inbound traffic over both IPv4 and IPv6.